A sales rep has account notes scattered across Notion pages and needs a slide deck by the afternoon. He has just created a Claude agent in the workspace and asks a colleague whether he must first teach it how to produce presentation files.

For the common formats, Notion has already supplied that. Product manager Eric Liu told Anthropic that Claude has a lot of great skills, so Notion preloaded the publicly available ones for making PowerPoints, PDFs and docs. Skills, in Liu's description, are mainly about how an agent does a piece of work. The preloaded set comes with the Claude agents in External Agents, the Notion feature built on Claude Managed Agents. Liu described this kind of job, such as a presentation for marketing or sales, as taking knowledge and generating an artifact.